**How do I hook up an OAuth-protected MCP server in the TypeScript Agent SDK?**

*Our app already has users going through an OAuth provider. Where does the token go?*

It goes in the server's `headers`. The Claude Agent SDK runs no interactive OAuth flow, so your application completes the flow and hands over the access token:

```typescript
// Implement getAccessTokenFromOAuthFlow for your OAuth provider.
const accessToken = await getAccessTokenFromOAuthFlow();

const options = {
  mcpServers: {
    "oauth-api": {
      type: "http",
      url: "https://api.example.com/mcp",
      headers: {
        Authorization: `Bearer ${accessToken}`
      }
    }
  },
  allowedTools: ["mcp__oauth-api__*"]
};
```

`getAccessTokenFromOAuthFlow` is a function you write yourself for your provider. The server is registered under the name `oauth-api`, and the wildcard `mcp__oauth-api__*` in `allowedTools` permits all of its tools.